An on-call engineer finds that the nightly job pulling data from Zoom can no longer authenticate, and he wants quick checks before a long investigation. The `zoom-oauth` skill of the Zoom plugin for Claude, in anthropics/knowledge-work-plugins, links to supporting files for each stage of that work:

- `RUNBOOK.md` is the 5-Minute Runbook, with preflight checks before deep debugging.
- `concepts/oauth-flows.md` explains which flow to use and how each works.
- `concepts/token-lifecycle.md` covers expiration, refresh and revocation.
- `examples/s2s-oauth-redis.md` is the link for production examples: Redis caching, MySQL storage and auto-refresh.
- `troubleshooting/common-errors.md` covers error codes 4700-4741.

He opens the runbook first, since it is meant to precede deep debugging. If the log shows a code between 4700 and 4741, the troubleshooting file is the next stop, and a suspected expired token sends him to the lifecycle page.